OAuth credentials are not the way to authenticate when Zoom Realtime Media Streams (RTMS) runs with the Video SDK; the SDK Key and SDK Secret take that role. The events to add carry a `session` prefix: `session.rtms_started` for the start and `session.rtms_stopped` for the stop. Both points come from the setup steps in the Zoom plugin for Claude's RTMS quickstart, where the app built on marketplace.zoom.us for this purpose is a Video SDK App.